Organization plugin management in Claude lets an organization decide how a plugin reaches its members. A plugin is a package of skills, MCP connectors, commands, and agents that is added to Claude as one unit. The organization has three choices for it: make the plugin available, have it installed by default, or make it required for members. On Team and Enterprise plans, an Owner also controls which plugin sources members see and whether members can add their own.